Registration for a city marathon opens in two weeks. The organizers run one Claude workspace for runner questions and another for volunteers, and their new Amazon S3 bucket has passed its test but is receiving nothing.

Passing the test doesn't route any data. Customer-owned storage in Enterprise Frontier Safeguards (EFS, in beta) is chosen workspace by workspace, so the organizers do this twice in the Claude Console:

1. Open the workspace's **Data retention** page.
2. Select the **Enterprise Frontier Safeguards** card.
3. Choose the bucket under **Sealed Safety Data storage**, the same setting as `inference_data_privacy.safeguards_storage` in the Admin API.
4. Save the workspace.

The change doesn't take effect right away, so it belongs well ahead of registration day, before either workspace carries traffic that must be stored in the bucket. Check the Anthropic organization first, since selecting a bucket creates a tie to treat as permanent.